**`safeguards_storage` value `none` (Anthropic C# SDK)**

`safeguards_storage` is a field on a Workspace in the Claude API, and `none` is the value of that field for zero data retention. The Anthropic C# SDK added `none` as a `safeguards_storage` value in version 13.23.0, which was released on 2026-12-18.